# Configuration review: four keys for a third-party Claude Desktop rollout

An administrator proposed these values for a third-party (3P) deployment of Claude Desktop, intending to turn on Unified Claude (beta), the combined Chat and Cowork experience with Cowork's agentic capabilities:

```
desktopHome: "Standard"
coworkTabEnabled: false
otlpAttrMaxChars: 100
inferenceGatewayAuthScheme: "sso"
```

**`desktopHome`: change before rollout.** The key arrived in v2.31226.0 (2026-10-08), which read an unrecognized value such as `Standard` as `off`. That value turned off Chat and Cowork entirely and left Code alone. The value that turned Unified Claude on was lowercase `standard`. Omitting the key kept the Chat and Cowork split until November 10, the date Unified Claude was to go on for all orgs.

**`coworkTabEnabled`: no effect here.** In v2.31226.0, setting `desktopHome` made this key inert, along with `chatTabEnabled` and `chatAdvancedFileAnalysisEnabled`. The Setup window matched that: its Allowed surfaces section added "Opt into the new Chat and Cowork unified view" and "Chat and Cowork unified view", hid Allow Chat, Allow Cowork and Advanced file analysis with their values kept, and used one "Chat and Cowork unified retention period" for both retention periods.

**`otlpAttrMaxChars`: out of range.** Added in v2.31226.0, it set where Cowork tasks and Code sessions cut captured content, such as a raw API body, in the OpenTelemetry export. The range was 256 to 15,000,000 characters, with 61,440 when unset, so 100 is too low.

**`inferenceGatewayAuthScheme`: depends on the version.** v2.26454.0 (2026-10-06) removed the end date for `sso`. With `inferenceCredentialKind` unset, as it is above, that release and later ones kept reading `sso` as `inferenceCredentialKind: "interactive"` after October 7, 2026. Earlier releases still stopped accepting it on that date, so check which versions the computers run.